# Where Claude Desktop looks for updates, and how often it takes them

Two managed-configuration keys shape update delivery in Claude Desktop on third-party (3P) deployments. One chooses the host that serves the update feed, and the other chooses the pace of releases.

**The host.** `updateViaUpdatesHost`, shown in the app as "Check for updates on releases.claude.com", is a boolean that defaults to `false` and has existed since version 1.26832.0. Turning it on moves the feed to `releases.claude.com`, which lets a network keep `api.anthropic.com` blocked. The feed and the installer come from different places: the installer is still fetched from `downloads.claude.ai`, and that host has to remain reachable.

One setup overrides the key. When an MDM (device management) profile points `bootstrapUrl` at a `config.claude.com` URL and `bootstrapEnabled` is left on, the app uses `releases.claude.com` for the feed regardless of the key's value. Enabling `updateViaUpdatesHost` is still the right move in that setup, because an older version of the app goes to that host only when the key is on.

**The pace.** `releaseChannel`, available since version 3.1623.0, accepts two values. With `stable`, the default and the behavior when the key is unset, a device takes each release as it rolls out. With `staggered`, updates come less often, usually on Thursdays, and typically trail `stable` by 7 to 14 days. The delay covers everything in a release, so security fixes arrive later along with features and other fixes.

The channel does not reach every device. Linux installs and Microsoft Store installs are unaffected by it. People who sign in to Claude.ai follow `stable`, except when their organization manages Claude Desktop from the Admin Console.